Hookify `prompt` event rules match the content of the user's prompt, and the writing-hookify-rules skill in Anthropic's hookify plugin labels them advanced. The skill's example has one condition, with `field: user_prompt`, `operator: contains` and `pattern: deploy to production`, and its message is a production deployment checklist.

```markdown
---
event: prompt
conditions:
  - field: user_prompt
    operator: contains
    pattern: deploy to production
---

Production deployment checklist:
- [ ] Tests passing?
- [ ] Reviewed by team?
- [ ] Monitoring ready?
```